A chief information officer at a manufacturer is starting a software selection and asks her architect what Claude's IDC connection offers on markets, products and suppliers. The architect checks the Claude marketplace listing for IDC Quanta, the connector to IDC's research library, and finds twelve tools (named operations) under the prefix `techleader`:

```
techleader_get_market
techleader_get_market_requirements
techleader_get_market_vendor_details
techleader_get_market_vendor_ratings
techleader_get_product
techleader_get_vendor
techleader_get_vendor_info
techleader_get_vst_data
techleader_list_market_categories
techleader_list_markets
techleader_list_products
techleader_list_vendors
```

Eight names use `get` and four use `list`, and together they make up half of the connector's 24 tools. He reports that the group covers markets, products and vendors. He adds that, according to the listing, a plain-language question to Claude can return a vendor scorecard with every figure linked to the original IDC document.